**Q: What do I need in place before starting with Zoom RTMS?**

The `zoom-rtms` skill in the partner-built Zoom plugin (GitHub repository anthropics/knowledge-work-plugins) lists these prerequisites for Zoom Realtime Media Streams (RTMS). The JavaScript SDK needs Node.js 20.3.0+, with 24 LTS recommended, and the Python SDK needs Python 3.10+. You also need a Zoom app with the RTMS feature enabled: a General App for meetings and webinars, or a Video SDK App for Video SDK sessions. Finally, you need a webhook endpoint for RTMS events and a server to receive WebSocket streams. If you lack RTMS access, the skill says to request it by posting your use case in the Zoom Developer Forum at https://devforum.zoom.us/.